**Claude Managed Agents in the Anthropic C# SDK: first releases**

Claude Managed Agents (abbreviated CMA) first gained support in the Anthropic C# SDK in version 12.13.0, released on 2026-04-08. Two later releases extended that support. Version 12.17.0 (2026-04-23) added Managed Agents Memory, which was in public beta at that release. Version 12.20.0 (2026-05-06) added Managed Agents multiagents and outcomes, webhooks, and vault validation.